Before committing to a newly launched Claude model or a framework update, Cresta wants to know what got better and what still needs work. It finds out by repeating a fixed set of evaluations, with tasks and scoring unchanged. The tasks are building a new agent, writing a test case for an agent, modifying an existing agent, and doing root cause analysis. They serve as a safety net and as Cresta's measure of how well its agent builder, Conductor, builds agents.